**Q: How do I tell whether my Claude account has the new memory or the old one?**

Open Claude's Settings and look at where memory lives and how the setting is worded.

- **New memory experience:** you see Settings > Memory, or a "Generate memory from chats" setting in Settings > Your Claude in the updated Settings layout.
- **Legacy memory experience:** you see Memory in Settings > Capabilities, or a "Generate memory from chat history" setting in the updated Settings layout.

The two labels are close, so check whether yours ends in "chats" or "chat history". The difference affects the steps for importing memory from another AI provider, and imports aren't currently available to Enterprise organizations on the legacy experience.